To get Aletheia's theorem environments without its ornament, Anthropic's math-olympiad skill leaves out `tcolorbox` and custom colors when it typesets a verified proof. It starts from `\documentclass[11pt]{article}` and loads `geometry` with `margin=1.25in`, `amsmath`, `amssymb`, `amsthm`, `mathtools`, `enumitem` with `shortlabels`, and `hyperref`. Six environments are declared, of which the remark is unnumbered:

```latex
\theoremstyle{plain}
\newtheorem{theorem}{Theorem}
\newtheorem{lemma}{Lemma}
\newtheorem{claim}{Claim}
\newtheorem{proposition}[theorem]{Proposition}

\theoremstyle{definition}
\newtheorem{definition}[theorem]{Definition}
\newtheorem*{remark}{Remark}
```

Together these lines form the preamble of the skill's LaTeX output template in `presentation_prompts.md`.